**Q: How should I organize my files before asking Claude Cowork to draft my reports' reviews? And where do the drafts end up?**

Drag everything you'll use into one working folder, for example `Reviews / 2026-Q1`, and point Claude Cowork at it. Include your career framework, the review template, last cycle's reviews and your team roster. The folder might hold files such as these, along with the previous reviews:

```
eng-career-framework.pdf
review-template.md
team-roster.md
```

Cowork reads the framework from that folder and writes one draft per report back to the same place. It also helps to create a Cowork project from the folder, because that keeps your framework and your writing voice attached.